**Posting agent notifications to a Slack channel (Claude Agent SDK, TypeScript)**

To see an agent's system notifications in Slack, register a callback under the Claude Agent SDK's `Notification` event and have it send a JSON body like `{"text": "Agent status: <message>"}` by POST. Setup on the Slack side comes first: add an app to the workspace and turn on incoming webhooks. That gives you the incoming webhook URL that replaces the placeholder below.

```typescript
import { HookCallback, NotificationHookInput } from "@anthropic-ai/claude-agent-sdk";

const notificationHandler: HookCallback = async (input, toolUseID, { signal }) => {
  const notification = input as NotificationHookInput;
  try {
    await fetch("https://hooks.slack.com/services/YOUR/WEBHOOK/URL", {
      method: "POST",
      headers: { "Content-Type": "application/json" },
      body: JSON.stringify({ text: `Agent status: ${notification.message}` }),
      signal
    });
  } catch (error) {
    console.error("Failed to send notification:", error);
  }
  return {};
};
```